`input.tab_id` on a `switch_tab` or `close_tab` call is copied by the Claude API into the text Claude receives: `Switched to tab {tab_id}` or `Closed tab {tab_id}`. For that reason, the browser use tool (`browser_toolset_20260801`) holds the value Claude passes to the same limits as a `tab_id` in a `browser_state` tab report. It must be non-empty, at most 4,096 characters, and without control characters or Unicode line or paragraph separators. If the value violates a limit, your executor returns error text with `is_error: true` and sends no `browser_state` block.